# Questions and answers: what you control in the advisor tool

The advisor tool (type `advisor_20260301`) lets an executor model in the Claude Messages API get strategic guidance from an advisor model that Anthropic runs server-side. It is a beta feature enabled with the header `advisor-tool-2026-03-01`. These answers separate the developer's settings from what the server handles.

**Can I choose where the advisor's transcript cache begins and ends?**
No. The tool's `caching` object, for example `{"type": "ephemeral", "ttl": "5m"}`, only turns caching on. It resembles the `cache_control` marker used on content blocks, yet it sets no breakpoint, and the server picks the boundaries.

**Can I make the advice readable with a parameter?**
Readability follows from the advisor model. Select one that returns plaintext, such as `claude-opus-4-8`, and confirm that your executor accepts it. For some executors, every accepted advisor returns encrypted advice.

**If the advice is encrypted, do I need to decrypt it for the executor?**
You don't. Return the `advisor_redacted_result` content as it came, and the server decrypts it. A plaintext `advisor_result` also goes back unchanged.

**Does sending a new request reset the `max_uses` limit on advisor calls?**
Not always. The limit belongs to the turn. Resuming after `pause_turn`, or sending a last message made up solely of `tool_result` blocks, stays inside the same turn, and the calls already made still count. Resuming with a resumption token under Resumable Messages (beta) works differently, since the limit then holds for each request.